**Q: I'm new to banking tech. Why does everyone treat AI agents in finance as a harder problem than agents elsewhere?**

Anthropic's financial services guide to building autonomous AI agents attributes it to the cost of mistakes. It says that building agents for this industry takes exceptional precision and accountability, because one wrong calculation or one data breach can trigger serious consequences. From that risk the guide draws three requirements: the agents need to understand complex regulations, they need to handle sensitive data securely, and they need to explain every decision they make. Accurate output alone would not meet that bar, since the guide also expects an agent to account for how it reached each decision.